Staring at a page of terms she doesn't plan to sign yet, an admin at a mining company worries that leaving will discard her answers. She only wants the staff drilling-log assistant to use newer models under its current retention arrangement.

What she wants is the data retention exemption, which lets an organization that already has Legacy zero data retention (Legacy ZDR) use supported Covered Models, the models that require data retention, under Legacy ZDR. On Claude Platform, when the Verification Portal shows the terms for Enterprise Frontier Safeguards (EFS, in beta), she clicks **Finish without terms**, or **Cancel** if that button isn't there. Eligible organizations marked **Internal use** get the exemption; those with HIPAA readiness turned on aren't covered.

Either button keeps the use she marked, and the terms can be accepted later. Neither button creates a new organization.